With roles and key policy already updated, a developer at a brewery-inventory assistant reaches the step of switching the bucket itself to the new encryption key and wonders how to refer to the key. The Amazon S3 bucket is customer-owned storage for Enterprise Frontier Safeguards (beta) on Claude Platform, and its IAM roles came from the team's own tooling.

Set the bucket's default encryption to the new key, named by its key ARN. The key also has to qualify: it must meet the same requirements that apply to the bucket's key when you create the bucket and its KMS key with your own tooling.

Once the default encryption points at that ARN, register the bucket again and activate it. The earlier External Storage should already have been deleted at the start of the key change.